Which ID form to use on Bedrock depends on how an integration connects. One that only goes through InvokeModel, like `boto3` `invoke_model` or a fine-tuning job, needs a dated ID, e.g. `anthropic.claude-haiku-4-5-20251001-v1:0`. On Bedrock's Messages-API endpoint the base IDs apply: `anthropic.claude-haiku-5-5` for Haiku 5.5, `anthropic.claude-fable-5-1` for Fable 5.1, `anthropic.claude-sonnet-5-5` for Sonnet 5.5 and `anthropic.claude-opus-5-5` for Opus 5.5. Reaching the recommended global endpoints means adding the prefix `global.`, as in `global.anthropic.claude-opus-5-5`. This guidance comes from the Claude Cookbooks CLAUDE.md in anthropics/claude-cookbooks.